**When a triage reply leaves the legal conversation**

Once a legal triage answer is headed into a ticket, a document or a channel that many non-legal colleagues share, it should carry a work-product header at the top. The wording depends on the user's role, set in `## Who's using this`, and is taken from `## Outputs` in the plugin configuration file:

```
~/.claude/plugins/config/claude-for-legal/product-legal/CLAUDE.md
```

This rule is an instruction to Claude in `is-this-a-problem`, the quick-question triage skill of the product-legal plugin in Anthropic's claude-for-legal GitHub repository.